**`ENABLE_CODE_SECURITY_REVIEW` and `SECURITY_GUIDANCE_DISABLE`**

`ENABLE_CODE_SECURITY_REVIEW=0` and `SECURITY_GUIDANCE_DISABLE=1` are the two broad environment switches of Claude Code's security-guidance plugin, which reviews Claude's code changes for vulnerabilities. The first disables all model-backed reviews at once, meaning the end-of-turn review and the commit review. The second disables the whole plugin without uninstalling it. The values differ: the first takes `0` and the second takes `1`.